**Q: Can someone paste a working curl command for getting a skill's details straight from Anthropic's API? I have an API key and the skill's ID.**

Put the ID in `$SKILL_ID` and the key in `$ANTHROPIC_API_KEY`, then call the Claude API's beta Get Skill endpoint:

```bash
curl https://api.anthropic.com/v1/skills/$SKILL_ID \
    -H 'anthropic-version: 2026-10-21' \
    -H "Authorization: Bearer $ANTHROPIC_API_KEY"
```

The skill ID is the last segment of the URL. This command sends the key as a bearer token in the `Authorization` header and sets `anthropic-version` to `2026-10-21`. On success you receive status 200 and a `BetaSkill` object in JSON. The host and authentication shown here are for `api.anthropic.com`; Claude Platform on AWS, Google Cloud (Anthropic managed) and Microsoft Foundry use different ones.